`client.beta.messages.create()` is the beta counterpart of `client.messages.create()` in the Anthropic TypeScript SDK. It sits under the client's `beta` property, the route to most Claude API beta features, although not to every one of them. A beta feature is a capability offered ahead of its general release, so that developers can test it and give Anthropic early feedback.

```typescript
const client = new Anthropic();
const response = await client.beta.messages.create({
  model: "claude-opus-5-6",
  max_tokens: 1024,
  messages: [{ role: "user", content: "Summarize this release plan." }],
  betas: ["context-management-2025-06-27"]
});
```

Here the `betas` field names the specific beta to enable, context editing.